Slack defaults, workspace and channel are the three levels that hold settings for Claude Tag, the feature where Claude is a teammate in Slack. The Slack defaults belong to the organization and live in claude.ai. Every Slack workspace inherits from those defaults, and every Slack channel inherits from its workspace. Inheritance isn't uniform, because each setting follows a rule of its own. Workspace and channel settings can be changed with the Claude Tag API (beta, Claude Enterprise only).